`determination` is the body parameter of the beta Respond to Review Case endpoint of the Claude API that carries an organization's conclusion on a compliance review case as a whole. A case is a record of messages that Anthropic flagged for review. The parameter takes `"violation"`, meaning the messages violated a policy, or `"no_violation"`, meaning they violated no policy. Anthropic doesn't check this value against `verdicts`, the optional conclusions on individual messages.

```json
{
  "determination": "no_violation"
}
```